A bakery chain's developer has a working feature that answers one question at a time about flour and butter stock. It sends requests to Claude in Amazon Bedrock, the Messages API on the `bedrock-mantle` endpoint. Management now wants an agent to handle restocking work, and the company wants to stay on Amazon Bedrock. The developer wonders whether anything there is made for that purpose before he starts assembling it by hand.

The product for running agents on Amazon Bedrock is Claude Managed Agents for Amazon Bedrock, and that is the name to look for. It is listed separately from Claude in Amazon Bedrock, which covers calling Claude through the Messages API at `/anthropic/v1/messages` on AWS-managed infrastructure. His existing question-and-answer calls belong to Claude in Amazon Bedrock, and the agent work points to Claude Managed Agents for Amazon Bedrock.